Every time a junior lawyer at a delivery company hands in a launch memo, the general counsel (GC) raises the same question. He would like that question answered in each memo before it reaches her desk.

Anthropic's Product Counsel plugin (`product-legal`, in the anthropics/claude-for-legal repository) collects it during setup. Under "What keeps you up at night?" the `cold-start-interview` skill asks, "What's the thing your GC asks about in every launch review?" The questions the GC always asks become mandatory checks on every memo produced by `/launch-review`. The same group of questions asks for the worst case that is actually realistic if a launch went wrong. "Someone sues us" is not the answer the skill wants; he is expected to say who would sue, for what, and whether it would stick.